**Multiple domains in Claude domain verification**

Domain verification for Claude single sign-on (SSO) accepts more than one domain per organization. The condition is that every domain is managed through a single Identity Provider (IdP), the service a company uses to log in to third-party applications. Anthropic does not support verifying domains from separate IdPs within the same organization. This applies when setting up SSO for Team plans, Enterprise plans and Claude Console organizations.